Users of a research tool keep staring at an empty screen while its agent makes one tool call after another, and the product designer wants something to show them during the wait. A Claude API beta announced on September 1, 2026, called progress notes from thinking, supplies that text. Claude writes short progress notes between tool calls, and setting `thinking.display` to `updates` returns them to the application. The designer's team can put those notes on screen so that users have something to read while the agent works. The beta header for the feature is `thinking-display-updates-2026-08-18`, and Anthropic introduced it as one of three betas for long conversations.